**Reviewing a teammate's Python shell wrapper for the Claude bash tool, I was about to delete `start_new_session=True` and give stderr its own pipe. Is there a reason to leave these alone?**

Keep both; each has a purpose. Anthropic's `BashSession` example launches the persistent shell this way, where `unset` holds the `-u` arguments that remove the API key and tokens:

```python
self.process = subprocess.Popen(
    ["/usr/bin/env", *unset, "/bin/bash"],
    stdin=subprocess.PIPE,
    stdout=subprocess.PIPE,
    stderr=subprocess.STDOUT,
    start_new_session=True,
    text=True,
)
```

`start_new_session=True` puts the shell in its own process group, which lets a timeout kill every child process that a command started. `stderr=subprocess.STDOUT` merges errors into the output stream in order, so an error message appears at the point where it occurred. Your application returns stdout and stderr together to Claude in the `tool_result` block.